**Options of the browser toolset (Anthropic Python SDK)**

`browser_toolset_20260801`, used through `client.beta.messages`, is one `tools[]` entry that declares a family of browser member tools such as `navigate` and `screenshot`. Your driver, a subclass of `BetaAbstractBrowserToolset20260801`, accepts five options: `configs`, `url_policy`, `file_policy`, `confirm` and `tool_configs`. Changing any of them means building a new toolset and a new tool runner. If `url_policy`, `file_policy` or `confirm` raises an exception, the browser call is refused.

```py
class MyBrowser(BetaAbstractBrowserToolset20260801):
    def __init__(self, backend, **options):
        super().__init__(**options)  # configs, url_policy, file_policy, confirm, tool_configs
        self.backend = backend
```